Sales and business development staff who receive an NDA (non-disclosure agreement) can run a first pass themselves before they ping the legal team. A three-way rating of GREEN, YELLOW or RED decides which inbound agreements deserve a lawyer's time, so lawyers look only at those that need them. This self-serve triage is provided by `nda-review`, a reference skill in the Commercial Counsel plugin (`commercial-legal`) of Anthropic's claude-for-legal repository on GitHub.